Switching a Linked billing app (Claude Platform OAuth, beta) to a domain that your organization hasn't proven is sometimes impossible until Anthropic finishes a review. In that period the Claude Console rejects the change outright, with no prompt to prove the domain, because the homepage and all non-local redirect URIs have to be on proven domains already. An app in testing is treated differently: its domains are checked for proof only at publishing. The stricter rule applies whenever the app's status reads **In review**.